**Q: Upstream address for the MCP tunnel proxy: can I include `/mcp` on the end?**

No. Anthropic's mcp-proxy, the container that routes tunnel traffic to your private MCP server (the "upstream"), expects that server's address as `scheme://host:port`. The port is mandatory, and a path is not allowed. If the upstream value contains a path, the proxy rejects it when it loads its config. A valid route in the `mcp-proxy.yaml` written by the `/create-docker-mcp-tunnel` command looks like this:

```yaml
routes:
  wiki: http://wiki-mcp.internal:8080
```

The path belongs on the calling side instead. When Claude reaches the server at `https://<subdomain>.<tunnel-domain>/<path>`, the path is whatever the upstream serves, such as `/mcp` for FastMCP.